**Practice problems: retention and platform settings for staff EFS**

The problems assume a company that offers Enterprise Frontier Safeguards (EFS, in beta) to its customers and creates an internal organization, a separate one for staff use of Claude, in the Verification Portal.

**Problem 1.** The customer-traffic organization has Legacy zero data retention (Legacy ZDR) organization-wide. An admin creates the internal organization on Monday and accepts the EFS terms on Tuesday. Is Legacy ZDR copied?

*Solution.* No. The copy happens only if the terms are accepted before the organization is created.

**Problem 2.** The order was right this time, but the new organization's Data retention page still shows **Anthropic managed** under **Policy for new workspaces**. What is unsafe to do?

*Solution.* Setting up EFS or a customer-managed key there, or turning off Anthropic Human Review, would stop the copy. Sending requests is also premature, because they are retained until Legacy ZDR is on. Other organizations aren't affected. Reload https://platform.claude.com/data-controls/retention in the Claude Console with the internal organization selected until **Legacy ZDR** appears, and contact the Anthropic account team if it doesn't.

**Problem 3.** The company uses US-only inference, and the new organization has three workspaces. How many must be checked?

*Solution.* All three, and before any requests are sent. Each workspace should have the US-only inference setting.

**Problem 4.** If the company had a Business Associate Agreement (BAA) with Anthropic, could it get EFS on Amazon Bedrock?

*Solution.* Not currently. With a BAA, EFS is unavailable on Amazon Bedrock and on Claude Models on Google Cloud (Google managed).